# How to Build a Media Settings Panel with the Zoom Video SDK for Web

These steps follow the Video SDK for Web reference in the Zoom plugin (`anthropics/knowledge-work-plugins`). They assume that `client` came from `ZoomVideo.createClient()` and has already joined a session, because `getMediaStream()` only works after `join()`.

**1. List the hardware.** `getDevices()` is called on `ZoomVideo` itself and is awaited. The result groups devices into three properties.

```javascript
const devices = await ZoomVideo.getDevices();
console.log('Cameras:', devices.cameras);
console.log('Microphones:', devices.microphones);
console.log('Speakers:', devices.speakers);
```

**2. Find out what is in use.** The media stream, the object that controls audio and video in the session, has one getter for each device type.

```javascript
const stream = client.getMediaStream();
const activeCamera = stream.getActiveCamera();
const activeMic = stream.getActiveMicrophone();
const activeSpeaker = stream.getActiveSpeaker();
```

**3. Apply the user's choice.** Each switch method takes a device ID.

```javascript
await stream.switchCamera(deviceId);
await stream.switchMicrophone(deviceId);
await stream.switchSpeaker(deviceId);
```

**4. Add a mirror toggle.** Mirroring is useful for self-view, the picture that users see of themselves. One method handles both states: `true` turns the mirror on and `false` turns it off.

```javascript
await stream.mirrorVideo(true);   // Enable mirror
await stream.mirrorVideo(false);  // Disable mirror
```

**5. Offer screen sharing with sound.** System audio is included in a share when `startShareScreen` receives an options object with `secondaryAudio` set to `true`, after the element used for the share.

```javascript
const shareElement = document.getElementById('share-element');
await stream.startShareScreen(shareElement, {
  secondaryAudio: true
});
```

Apart from the device listing in the first step, every call in this panel is a method of the same stream object.